SDK spans, the OpenTelemetry spans that a Claude SDK produces, travel straight from the developer's environment to the developer's own exporter. That path differs from the one taken by spans that the Claude API emits for model requests and tool uses. Anthropic sends those API spans to a *destination*, an OTLP endpoint with authentication details configured for the organization.